Backstage at a touring theater company, an old server still relays Claude's questions to the props inventory, though a tested replacement already handles calls. The volunteer admin wants the old one stopped with nothing left running on a timer.

A departing Docker Compose host of a Claude Enterprise MCP tunnel is stopped from the install's deployment directory. The command stops the tunnel client and then removes the containers:

```bash
docker compose stop tunnel-client && docker compose down
```

Next, remove any daily renewal of this install from the host's schedule. Then run `docker compose ls -a`. If it shows other projects from this directory, repeat the stop for each one, adding `-p <name>` after both uses of `docker compose`:

```bash
docker compose -p <name> stop tunnel-client && docker compose -p <name> down
```

Revoking tokens, revoking an unused certificate authority and deleting credentials follow afterwards.